**Briefing: adjusting what users see in Zoom Client View**

Client View, part of the Zoom Meeting SDK for the web, renders a full-page meeting with the standard Zoom interface and is intended for quick integration with minimal customization. The Zoom plugin's Client View skill documents the `ZoomMtg` methods that adjust that interface.

*Visibility switches.* A group of methods takes `{ show: true }` to show an element and `false` to hide it. `showMeetingHeader` governs the meeting header, `showInviteFunction` the invite button, `showJoinAudioFunction` the join audio button, `showCalloutFunction` the callout button and `showRecordFunction` the record button. To redraw the interface with new options, call `reRender`:

```javascript
ZoomMtg.reRender({ lang: 'de-DE' });
```

*Recording and sharing.* Recording itself starts with `ZoomMtg.record({ record: true })` and stops when `false` is passed. `ZoomMtg.startScreenShare({})` begins screen sharing, and `ZoomMtg.shareSource({ source })` shares a specific source in Electron.

*Virtual backgrounds.* Support can be tested before an image is applied:

```javascript
ZoomMtg.isSupportVirtualBackground({
  success: (data) => console.log(data.result.isSupport)
});
ZoomMtg.setVirtualBackground({ imageUrl: '...' });
```

`getVirtualBackgroundStatus({ success })` reads the status, and a host can lock the background with `lockVirtualBackground({ lock: true })`.

*Reading context.* An app can look up the current user with `getCurrentUser({ success })`, finding it at `res.result.currentUser`. Meeting details come from `getCurrentMeetingInfo({ success })` and the SDK version from `getWebSDKVersion({ success })`. The method for all attendees is `getAttendeeslist({})`, written with a lowercase "l" in "list".